# How to block `rm -rf` with a Claude Code hook on macOS or Linux

These steps add a `PreToolUse` hook, which Claude Code runs before a tool call executes, so that Bash commands containing `rm -rf` are denied.

**1. Install `jq`.** The script parses its JSON input with `jq`, so the tool must be installed and reachable on your `PATH`.

**2. Register the hook** in a settings file such as the project's `.claude/settings.json`:

```json
{
  "hooks": {
    "PreToolUse": [
      {
        "matcher": "Bash",
        "hooks": [
          {
            "type": "command",
            "if": "Bash(rm *)",
            "command": "${CLAUDE_PROJECT_DIR}/.claude/hooks/block-rm.sh",
            "args": []
          }
        ]
      }
    ]
  }
}
```

**3. Save the script** as `.claude/hooks/block-rm.sh`:

```bash
#!/bin/bash
COMMAND=$(jq -er '.tool_input.command // ""') || {
  echo '{"hookSpecificOutput": {"hookEventName": "PreToolUse", "permissionDecision": "deny", "permissionDecisionReason": "Hook could not read its input"}}'
  exit 0
}

if echo "$COMMAND" | grep -q 'rm -rf'; then
  jq -n '{
    hookSpecificOutput: {
      hookEventName: "PreToolUse",
      permissionDecision: "deny",
      permissionDecisionReason: "Destructive command blocked by hook"
    }
  }'
else
  exit 0
fi
```

**4. Make it executable** from a shell in the project directory, or Claude Code cannot run it:

```bash
chmod +x .claude/hooks/block-rm.sh
```

The script has three outcomes. Input that `jq` can't read produces a denial with the reason "Hook could not read its input", followed by exit code 0. A command containing `rm -rf` produces a denial built with `jq -n`. Anything else, such as `rm file.txt`, reaches `exit 0` with no decision. Readable input that lacks a command falls into that last group, because `// ""` turns the missing value into an empty string.